**Q: So if I'm reading it right, asking for a summary of a single test run is a fair request for TestDino's testdino-runs skill, and it isn't only for hunting failures?**

Right, summarizing one test run is explicitly among the good requests. The testdino-runs skill, which ships in the TestDino plugin in the GitHub repository anthropics/claude-plugins-community and handles automated test results, names four requests that suit it:

- show failed runs on a branch
- inspect flaky tests
- summarize one test run
- debug a failing testcase with history

For the summary, the relevant step in the skill's preferred flow is `get_run_details`, the tool for one specific run, with `list_testruns` used first if you don't know the exact run ID or counter. Debugging with history points to `debug_testcase`.